**I changed models once in Claude Code and now every session uses that model. Why?**

*I only wanted Sonnet for one small job, so I picked it with `/model`. Now it's stuck.*

That is the designed behavior. In the Claude Code terminal, `/model` does two things: it switches the model, and it saves your choice as the default. Your one-off pick became the new default.

For a change that lasts only for the current session, open the picker and press `s`:

```text
/model
```

Pressing `s` in the `/model` picker applies the switch to this session alone. To undo what already happened, run `/model` again and choose the model that you want as your default, since that selection gets saved in the same way.